Download CSV is a button in Code Review admin settings, announced in the Claude Code 2.1.323 changelog. It exports review costs per repository. The costs can be broken down by month, week or day, and the export can cover one repository, one GitHub organization or all of them. The entry is marked as a Code Review addition in that release.